**Starting a Claude Code cloud task from a deploy pipeline, and fixing a 401**

Priyanka runs releases for a logistics company and wants Claude to check each deploy as soon as the pipeline finishes. She pasted a sample command into her pipeline, and every call came back with a `401` error.

Her approach is right. A Claude Code cloud scheduled task (formerly a routine, in research preview on Pro, Max, Ultra, Team, and Enterprise plans) with an API trigger starts when it receives a POST at this endpoint:

```text
https://api.anthropic.com/v1/claude_code/routines/<task ID>/fire
```

The task's bearer token goes in the `Authorization` header. The `401` is an authentication error, which is what happens when the sample's placeholder task ID and token are left in place. She must substitute the **Fire URL** and token she copied while adding the API trigger at claude.ai/code/routines. That token is shown only once.